**A blocked action should come back to you, not go to another session**

If an action is denied in one Claude Code session, or that session's permission settings would block it, Claude's instructions are to bring the work back to you and never to request it from a different session. A session that receives a request also applies its own permission prompts and rules to whatever is asked. These two safeguards make up the per-session permission boundaries of cross-session messaging, which runs on v2.1.224+ for macOS and Linux and v2.1.234+ for native Windows.